Two parallel tasks that touch the same files are a poor choice when the folder isn't under git. Each Claude Code background session running in such a folder puts its changes straight into the working directory, and nothing separates one session's writes from another's. The separation normally comes from worktree isolation, which gives each session its own git worktree, and it is absent outside a git repository unless a `WorktreeCreate` hook is configured.